The owner of a garden-planning service tells her contractor to "run Claude on AWS" and to adopt new capabilities as soon as Anthropic releases them. The contractor finds two AWS options and needs to know which one matches that request.

Claude Platform on AWS is the match. Anthropic operates it, and it has same-day feature parity with the first-party Claude API. Amazon Bedrock is a different thing: it is a third-party platform, as are Google Cloud Vertex AI and Microsoft Foundry, and its feature set differs.

The gap shows in specific features. Web fetch and web search are GA on Claude Platform on AWS but not supported on Amazon Bedrock. Message threads are in beta on Claude Platform on AWS and also not supported on Bedrock. Parity doesn't remove the need to check: the contractor should still confirm each feature's availability on Claude Platform on AWS before writing code around it.